`AnthropicClient`, `AnthropicOkHttpClient`, `Message`, `MessageCreateParams` and `Model` are the five types imported for a basic Claude API request with the Anthropic Java SDK. The first lives in `com.anthropic.client`, the second in `com.anthropic.client.okhttp`, and the remaining three in `com.anthropic.models.messages`. Their import statements are:

```java
import com.anthropic.client.AnthropicClient;
import com.anthropic.client.okhttp.AnthropicOkHttpClient;
import com.anthropic.models.messages.Message;
import com.anthropic.models.messages.MessageCreateParams;
import com.anthropic.models.messages.Model;
```